**Q: What are `has_more` and `next_page` for in the cost report response? I'm calling it with plain cURL.**

They drive pagination, which cURL users of the Usage and Cost Analytics API handle themselves. This applies to the beta cost report by claude.ai project and project tag for Claude Enterprise organizations. Each response holds its rows in the `data` list. Check `has_more`: unless it is `false`, more rows are waiting. Send the identical request again, adding `page` with the value that the last response gave in `next_page`, and repeat until `has_more` comes back `false`.

If you'd rather skip that loop, the SDK and the `ant` CLI both request every page automatically.